**Screening an MCP authorization idea before drafting**

An authorization gap that exists in only one vendor's product, or that lacks real demand from deployments, may not justify a change to the Model Context Protocol (MCP). Even a genuine gap has four possible homes: an upstream standards body, an unofficial extension, an official extension in the ext-auth repository, or the core specification. Demand and placement are therefore examined before effort goes into writing a SEP proposal. The MCP Authorization Interest Group frames this check as two questions for each problem pitch: is it worth solving, and does it belong here?